**Q: What actually happens inside one round of /math-proof:siege?**

Each round of the math-proof plugin's `/math-proof:siege` loop, running from round 1 up to the MAX_ROUNDS setting (14 by default), has four steps:

- **(a) Plan:** one `math-proof-judge` sub-agent is launched with the plan brief and writes the round's queries, which are self-contained questions.
- **(b) Check:** the bookkeeping script `ledger.py` updates the ledger of claims and prints a verdict.
- **(c) Wave:** worker sub-agents answer the round's queries.
- **(d) Screen:** nothing is launched, since the next round's plan judge screens the answers.

After step (d), `state.md` is updated to the next round's plan phase and the loop continues.